**Should my agent's prompt spell out the memory folder? I was going to pass a mount path at session create and then repeat it in the instructions.**

There is no path to pass. In a self-hosted Claude Managed Agents session, the location of a memory store comes from the store's name and is not a settable field. It always falls under `/mnt/memory/`, so a store called "User Preferences" appears at `/mnt/memory/user-preferences/`. Cloud sessions, where Anthropic runs the container, use that same path.

The session's system prompt already describes the path to the agent. What you supply at session create is the attachment itself:

```python
resources=[{"type": "memory_store", "memory_store_id": ..., "access": ...}]
```

The download to that path is done by `EnvironmentWorker`, the SDK worker available in Python, TypeScript and Go.